**Shared environments for Claude Code cloud sessions**

Shared environments are cloud environments that organization Owners create on the Cloud environments page, with settings that members can't change. Owners pick one of them as the organization's default. Anthropic's enterprise guide to securing coding agents (November 23, 2026) presents this as the baseline way to contain Claude Code cloud sessions. It stops short of a lock, because on Anthropic-hosted environments developers can still create personal environments with their own settings. Locking containment means running Claude Code on infrastructure that the organization operates.